Writing the change ticket for a move from 0.18.0 to 0.20.0, a developer at a laundry-locker service needs a short list of what might behave differently around request headers and monitoring for its customer-chat agents.

Self-hosted Claude Managed Agents 0.20.0 differs from 0.18.0 in three such areas:

* **Custom headers:** An underscore in an `inference.headers` name is read as a hyphen, and the server doesn't start with a reserved or repeated name.
* **Trace export:** When traces are exported, the server forwards a caller's `tracestate` header along with `traceparent`. An MCP server or model gateway that rejects unknown headers has to allow `tracestate`.
* **Log export:** `OTEL_LOGS_EXPORTER`, which 0.18.0 ignores, now has an effect. Unset it unless the server log should be exported. A value other than `otlp`, `console`, or `none` keeps the server from starting, and log lines sent with `otlp` can identify people.